**Q: I've been registering custom tools from a Claude Code mod for a while. Can I now label one as read-only or destructive, and can a tool hand Claude an image or finish the turn?**

Claude Code 2.1.333 added all of that. Tools that a mod registers with `$.tool.register` can carry traits: read-only, concurrency-safe, destructive, runs code, a search hint, a when-to-use line and a display title.

The mod's answer to `tool.run` gained two fields. `content` gives Claude text and image blocks for the tool call, which covers the image case. `isEnd` ends the turn after the tool call.